# Team style guide: three ways to take something out of `multiagent`

Services in several languages update our agents on Claude Managed Agents, which is in beta (`managed-agents-2026-04-01`). The `multiagent` block controls delegation to subagents and dynamic workflows. Commit messages often say "remove", so this guide asks authors to name which of three operations they mean.

## Clear the block

The request sends `"multiagent": null`, and the whole block goes away. Use the spelling for your SDK:

| SDK | Write |
| --- | --- |
| Python | `multiagent=None` |
| TypeScript | `multiagent: null` |
| Ruby | `multiagent: nil` |
| C# | `Multiagent = null` |
| Go | `Multiagent: param.NullStruct[anthropic.BetaManagedAgentsMultiagentParamsUnion]()` |
| Java | `.multiagent(Optional.empty())` |
| Rust | `.multiagent(Nullable::Null)` |
| PHP | `requestOptions: ['extraBodyParams' => ['multiagent' => null]]` |

Leaving the field out of the update is a different request, because omitted fields are preserved.

## Reset one setting

A `null` placed on a single setting inside the block restores that setting's default. Never describe this as disabling. With the Python argument `multiagent={"type": "multiagent_20261001", "workflows": None}`, dynamic workflows end up on, since on is the default for `workflows`.

## Change a setting's type

When the stored block and the update are both `multiagent_20261001`, a setting sent with a new `type`, for instance `{"type": "disabled"}`, replaces the stored setting outright. It isn't merged with the old one, and whatever fields it lacks are filled with defaults. Reviewers should confirm that no previous value inside that setting was expected to survive.